**Decision guide: should you enable read-only mode for Claude Tag?**

Claude Tag read-only mode is a setting for the whole organization that limits what people can change by hand in claude.ai and Slack. Its purpose is to help Claude stay as configured by your pipeline, that is, the scripts or Terraform configuration calling the Claude Tag API (in beta, and limited to Claude Enterprise organizations). These questions help with the choice.

**Should setting changes arrive through the pipeline?** If yes, the mode fits. People lose the ability to turn Claude on or off and to alter other setting values, including the instructions and the model.

**Do manual edits keep overriding pipeline values?** That is the second reason to enable it.

**Do you expect it to freeze Claude's access?** It will not. A Claude Tag Bundle grants Claude access to things such as repositories, and the mode has exceptions that let people edit a Bundle's contents. Access can therefore still grow. Plan for the pipeline to compare the repositories, plugins, credentials, and domains in every Bundle against the values it set, which catches some of these changes.

**Will you need changes that the API can't make?** Disconnecting a Slack workspace is one: the mode refuses it and no endpoint performs it. An organization owner must switch the mode off first, and no manual change is refused by the mode until an owner switches it back on.